**Once our agency qualifies as a government entity for Cyber Verification Program Specialized Access, I assume we're exempt from the rest of Anthropic's security checklist?**

That assumption is mistaken. A FISMA Authority to Operate with an annual independent Inspector General assessment against NIST SP 800-53, or an equivalent national scheme, satisfies only Managed Devices and Malware Protection, Background Checks, and Incident Procedure. Every other requirement stays in force, including:

- Multi-Factor Authentication
- Credential Management
- Single Sign-On and Organization Accounts
- Approved Users
- Gateways
- Customer-Operated Credential Systems
- Revocation
- Offboarding
- Network Egress

For example, your agency still needs phishing-resistant multi-factor authentication, must be able to revoke a compromised credential or identity within 24 hours, and must remove departed or reassigned Approved Users and their workload identities from the Granted Workspace within 3 business days.